A latency lever is a change that shortens some part of a task's wait in a Claude API application, such as the number of calls, the time to first token, output generation or time outside the model. A lever helps only if it reaches the part where the time actually goes. When a user brings an idea to `/claude-api latency-optimize` and most of the time lies somewhere that idea cannot reach, the workflow handles the user's idea first and then mentions, once, a lever that does reach it.